**`s3:GetObject`, `s3:PutObject`, `kms:GenerateDataKey` and `kms:Decrypt` in an EFS grant**

These four permissions are what an end customer gives a platform's AWS role when the end customer holds its own bucket and key for Enterprise Frontier Safeguards (EFS) on Amazon Bedrock. The two S3 actions are granted only on `amazon-bedrock-retention-storage-validation/*`. The two KMS actions are granted on the key. Together they let the platform, the company serving Claude to that end customer, save the bucket on the end customer's Bedrock project.